**Building a session debugger that reads events, resources and threads. Full list of what `sessions.get` unlocks, please. Claude Models on Google Cloud (Anthropic managed).**

That one Google Cloud IAM permission authorizes nine GET routes:

```
GET /v1/sessions/{session_id}
GET /v1/sessions/{session_id}/events
GET /v1/sessions/{session_id}/events/stream
GET /v1/sessions/{session_id}/resources
GET /v1/sessions/{session_id}/resources/{resource_id}
GET /v1/sessions/{session_id}/threads
GET /v1/sessions/{session_id}/threads/{thread_id}
GET /v1/sessions/{session_id}/threads/{thread_id}/events
GET /v1/sessions/{session_id}/threads/{thread_id}/stream
```

All three predefined roles include it, so a debugger that only reads can run with `roles/claude.viewer`. Know what that grant means: the Viewer role can read the full event history of every session, not only the one being debugged. Listing sessions with `GET /v1/sessions` needs `sessions.list`, which Viewer also holds.